# Troubleshooting: Creating a Claude API Service Account Fails

This entry covers `POST /v1/organizations/service_accounts`, the beta Claude API endpoint that creates a service account (a named workload identity in your organization).

**The request was sent with an Admin API key.** This endpoint does not accept Admin API keys. Replace the key with an OAuth access token that has the `org:admin` scope. Such a token comes either from `ant auth login --scope org:admin` or from a workload identity federation rule.

**The response is HTTP 409.** The value of `name` is already taken. Service account names are unique within an organization, so a second `ci-deploy-bot` conflicts with the first. Choose another name.

**The name is missing or has the wrong form.** Of all the body parameters, only `name` is required. It is a slug, built from lowercase letters, digits and hyphens, with at least 1 and at most 255 characters. A value such as `CI Deploy Bot` breaks the format through its capitals and spaces, while `ci-deploy-bot` satisfies it.

**The request asks for `"organization_role": "admin"` and does not go through.** An account with the `admin` role may need to be created with an interactive credential. That term means a user OAuth token or a Console session. If the failing call used a token from a federation rule, try again with one of those two.

**The response is HTTP 403.** Look at `error.details.error_code` in the response body. This endpoint has one code of its own, `sandbox_egress_restricted`, which arrives with status 403. The general HTTP errors of the Claude API can also be returned, so read the field before you assume that a 403 carries this code.